**Q: I found a file called `legal-clinic/references/plausibility-bands/CA.md` in Anthropic's claude-for-legal repo. What's it for?**

It is a reference file for the legal-clinic plugin, titled Claude for Law School Clinics, which serves clinics where law students provide free legal services under the supervision of clinical professors. The file lists rough plausibility ranges for common legal deadlines: windows within which a correctly calculated due date would typically fall. It holds two tables, one for California deadline types and one for federal ones. The federal table is always loaded alongside whichever state's bands are in use, so a California clinic gets both sets. The ranges are rough checks and are not computations of any actual deadline.